**Q: Hi, first week with Claude Code plugins. In the plugin dialog, how do I pick several to install, and can I keep the ones I use most near the top?**

Press Space on a plugin to toggle its selection, then press I to install the plugins you selected. To keep a favorite handy, select it and press F, and it then sorts near the top of the Installed tab.

These keys belong to the `Plugin` keybinding context, which covers the dialog where you browse, discover and manage plugins. The action names are `plugin:toggle` (Space), `plugin:install` (I) and `plugin:favorite` (F). You can assign other keys by running `/keybindings` and adding a `Plugin` block to `~/.claude/keybindings.json`.